A build log or test report can contain anything, so an application shouldn't pass it along as trusted content. When such text becomes the late result of an async tool on the Claude Messages API, prefix it with its origin, for example "Output of the tests of api:". Naming the work again can also help the model (`claude-opus-5-6` in Anthropic's Python loop) distinguish one call from another. Errors get no exemption if they quote the log. The remaining step is escaping angle brackets:

```python
escaped = output.replace("<", "&lt;").replace(">", "&gt;")
```